A research coordinator at a nonprofit has built up months of work in her Claude Max account. Her director wants the staff on a shared plan, and she is asked to set it up from that account. She wants to know whether she'll start from zero and whether she can undo the change.

The answer lies in the Claude Team plan upgrade flow at claude.ai/upgrade. If she sees the "Keep your personal account separate" checkbox, the default is an in-place upgrade: her existing organization itself becomes the Team organization. Its organization ID stays the same, and some of her content carries over to the Team plan. Only some content migrates, not all of it.

The move is one-way. Once content has been moved into an organization, it can't be moved back to a personal account, so she should decide about the checkbox before completing the upgrade.